**Clean LaTeX/PDF output after verification**

A clean LaTeX/PDF write-up of a competition math solution is produced only once that solution has passed verification, when the work is done by the math-olympiad plugin for Claude Code. Checking comes first and typesetting follows. In the README of this plugin, which belongs to Anthropic's `claude-plugins-official` marketplace, the step that generates the formatted output is called the presentation pass.